**Q: I updated the instructions on our Claude Tag Bundle through the API, and the call succeeded, but the session that was already going in Slack still follows the old ones. Did the change fail?**

The change worked, and this is expected behavior. When you change a Bundle's `instructions` with the Claude API's beta Update Bundle endpoint, `POST /v1/organizations/claude_tag/bundles/{bundle_id}`, only sessions that start after the change use the new text. Sessions that were already running keep the instructions they started with.

A Bundle is a named set of access that Claude can use in a Slack channel or workspace, and its instructions are added to those of every session that can use it. To see your new instructions in effect, check a session that started after the update.